`BetaEligibilityListFile` is the Claude API object that records the length and hash of an eligibility list version's file. Both values describe the file itself, not a compressed transfer of it. The `sha256` field is a string containing the SHA-256 of the file's bytes, written as 64 lowercase hexadecimal characters. The `size_bytes` field is a number in int32 format giving the file's length in bytes.

```
BetaEligibilityListFile object
  sha256: string
  size_bytes: number   (format: int32)
```